**Ending users' existing sign-ins to a plugin server**

To end the sign-ins that users already hold for a plugin's remote MCP server in Claude Desktop on 3P (third-party), an administrator revokes them at the server's authorization server. This step is separate from cutting off connections. After the server is blocked or its plugin is removed, new sessions no longer connect, yet the earlier sign-ins remain unrevoked on each device. The plugin server lists, `allowedPluginMcpServers` and `deniedPluginMcpServers`, don't perform the revocation.